**Turning a per-agent spinner on and off**

A UI that shows a spinner beside each agent in a Claude Managed Agents (beta) multiagent session can drive it from the session stream. The spinner turns on when a thread starts activity, signaled by `session.thread_status_running`. It turns off when the thread goes idle, but the label to show next depends on the cause: the thread may be awaiting input, or it may have paused at the session's shared budget. The event for both is `session.thread_status_idle`, so the client has to read its `stop_reason`, which is shaped like `session.status_idle.stop_reason`.